`limit` has no API-wide ceiling in the Claude Platform Compliance API, because each list endpoint defines its own range. A value above the maximum returns a 400 `invalid_request_error` such as this one:

```text
limit: Input should be less than or equal to 1000
```

The number in that message is the maximum of the endpoint that was called. Reading 1000 there says nothing about the other list endpoints.